**Checking a token's audience, scopes or expiry in the terminal**

After authorizing an HTTP or SSE MCP server, you can read who issued the access token, its audience and subject, its scopes, when it was issued and how its expiry relates to the present. These claims are only decoded, with no signature check. An opaque token is described by what the token response reported: `scope` and `expires_in`. Looking before any authorization yields just a message that OAuth information doesn't exist yet. This view, which matches the OAuth fields of the web client's Connection Info, is the Auth tab of the MCP Inspector TUI.